Staging an already-paid card charge as a bill creates a liability that does not exist and sets up a real double payment. Charges from Ramp or Expensify fall in this category, so they get coded but stay out of the payables list, in a bucket apart from the bill inbox, and the summary says so. Claude receives this instruction from the ap-processor skill, the accounts-payable part of Anthropic's Small Business plugin.